An hourly forecast tool needs coordinates on every call, while the number of hours can be skipped and, when given, should fall between 1 and 24. A Python Claude Agent SDK custom tool expresses these rules with `"minimum": 1`, `"maximum": 24` and a `required` list that names only the two coordinates. All of it goes into the JSON Schema form of the input schema, the third argument of the `@tool` decorator.

```python
from claude_agent_sdk import tool


@tool(
    "get_precipitation_chance",
    "Get the hourly precipitation probability for a location",
    {
        "type": "object",
        "properties": {
            "latitude": {"type": "number"},
            "longitude": {"type": "number"},
            "hours": {
                "type": "integer",
                "minimum": 1,
                "maximum": 24,
                "description": "How many hours of forecast to return",
            },
        },
        # 'hours' is left out of required, so Claude can omit it
        "required": ["latitude", "longitude"],
    },
)
async def get_precipitation_chance(args):
    return {"content": [{"type": "text", "text": "..."}]}
```